**Q: Grepping our Go repo before the Claude SDK v2 upgrade turned up `BetaMessageParamClearAt` and a few `OutputConfig` assignments on beta messages. What do those become?**

Both fields belong to the system role now. The Go SDK v2, which uses API version `2026-10-21`, makes `BetaMessageParam` a union with one type per role, and `ClearAt` and `OutputConfig` moved from `BetaMessageParam` to `BetaSystemMessageParam`. Set them on a `BetaSystemMessageParam`, which goes in the union's `OfSystem` field as a pointer.

The names followed the field. The `BetaMessageParamClearAt` type and its constants now have names that start with `BetaSystemMessageParamClearAt`, so replace the old prefix with the new one wherever your search found it. These are beta types, so code that uses only the non-beta `MessageParam` has nothing to rename here.